Frontmatter parsing in the Claude Managed Agents repository skill scanner is lenient. The scanner reads the YAML `name` and `description` at the top of each `.claude/skills/<name>/SKILL.md` in a mounted GitHub repository (beta, `anthropic_cloud` environments only). A file with no frontmatter is still announced, taking its directory name as its name and carrying an empty description. CRLF line endings parse fine. A long description is flattened to one line and truncated past 2,000 characters.